**Q: What is "message architecture" in the competitive-brief skill?**

Message architecture analysis is how the competitive-brief skill in Anthropic's product-management plugin examines the way each competitor communicates value. It has four levels:

- **Level 1, Category**: what category the competitor claims, such as CRM, project management or collaboration platform.
- **Level 2, Differentiator**: what makes it different within that category, such as AI-powered, all-in-one or developer-first.
- **Level 3, Value Proposition**: what outcome it promises, such as close deals faster, ship products faster or never miss a deadline.
- **Level 4, Proof Points**: what evidence it provides, such as customer logos, metrics, awards and case studies.

Under this scheme "AI-powered" counts as a differentiator, while "close deals faster" counts as a value proposition.